**Which models can act as a fallback for the one I'm using?**

*I'm setting the `fallbacks` parameter on the Claude Messages API. Can I name any model there as the backup?*

Each primary model accepts a particular set of fallback models, and the beta Models API tells you which. Call `GET /v1/models`, find the entry for your primary model, and read `allowed_fallback_models`. It is an array of the model IDs that this model accepts as `fallbacks[i].model` in a Messages API request, so choose your backup from those IDs.

An empty array has a specific meaning: the `fallbacks` parameter is not supported when that model is the primary. It does not signal that every model is allowed. The field's type also permits `null`, which your code should handle.